Pasting the wrong thing during sign-in, such as a web address or a verification code, leaves the prompt in place as of Claude Code 2.1.326. The user is told what to do instead and can then paste the correct code. If a code is rejected, the reason appears under it. That explanation, along with a proper text field for entering the code, is part of the 2.1.326 update to the `/login` screen.